A single correct case is the easy part of AI for personal injury law; the hard part is still being right on "the hundred-thousandth case" at a cost a firm can afford. This was how Emre Yamangil, EvenUp's Principal Machine Learning Engineer, framed the problem in Anthropic's case study. EvenUp, whose platform runs on Claude models, tracks the cost of every task so that a spike can be traced to its origin within a day.